A developer at a greeting-card shop generates verses through the Claude API and has long turned up a randomness setting to get more varied rhymes. After she switches the request to Claude Opus 4.8, every call fails with a 400 `invalid_request_error`.

The cause is the `temperature` field still sitting in her request. The sampling parameters `temperature`, `top_p` and `top_k` are removed on Claude Opus 5.6, Claude Sonnet 5.6, Claude Opus 5.5, Claude Opus 5, Fable 5, 5.1 and 5.2, Opus 4.8 and Opus 4.7. Sending any one of the three returns a 400, so trading `temperature` for `top_p` does not help. She fixes the error by deleting the parameter from the request.

Claude Sonnet 5.6 has one narrow exception: it can accept a default value before API version `2026-10-21`.